Creating a message batch and later looking it up by ID takes two calls in the Anthropic Go SDK (anthropic-sdk-go), and each one yields an `*anthropic.MessageBatch` and an `error`. Creation is a POST to /v1/messages/batches, made by `client.Messages.Batches.New`. Retrieval is a GET to /v1/messages/batches/{message_batch_id}, made by `client.Messages.Batches.Get`, which needs the `messageBatchID` string and a query value.

```go
// params is an anthropic.MessageBatchNewParams
created, err := client.Messages.Batches.New(ctx, params)

// messageBatchID is a string; query is an anthropic.MessageBatchGetParams
fetched, err := client.Messages.Batches.Get(ctx, messageBatchID, query)
```